Before tuning a prompt for Claude, a developer needs to know what a successful result looks like, needs tests that measure results against that definition, and needs an initial prompt to revise. These items are clearly defined success criteria, empirical tests and a first draft prompt. Together they are the three prerequisites that Anthropic's prompt engineering guide takes for granted.